The logo of a Linked billing (beta) OAuth app in the Claude Console must meet four limits:

- Format: PNG or JPEG
- Shape: square
- Side length: 256 to 2,048 pixels
- File size: at most 2 MB

An uploaded logo saves at once. The homepage behaves differently: after typing it on the **Appearance** tab, the developer has to click **Save changes**.